A single tool is listed for the connector that gives Claude access to Clarivate's regulatory CMC (chemistry, manufacturing and controls) content for small molecule and biologic drug products. Its name is `Cortellis_CMC_Intelligence_Agent`. The connector that provides it is the Cortellis CMC Intelligence MCP (Model Context Protocol), found in the Claude marketplace on claude.com.